**`mount_path`, `url` and `authorization_token` on a repository resource (Claude Managed Agents, Ruby)**

`mount_path` says where a GitHub repository is mounted for a session in the beta Claude Managed Agents API, for example `"/workspace/repo"`. It is one key of a session resource whose `type` is `"github_repository"`. The same hash has `url`, the repository's address, and `authorization_token`, a GitHub token such as `"ghp_..."`. In Ruby, the hash is an element of the `resources` array passed to `client.beta.sessions.create`.

```ruby
resources: [
  {
    type: "github_repository",
    url: "https://github.com/org/repo",
    mount_path: "/workspace/repo",
    authorization_token: "ghp_your_github_token"
  }
]
```